**Q: What do I have to fill in before using the post-parity burndown prompt?**

The post-parity burndown prompt in Anthropic's Claude Code Migration Kit, `prompts/06-post-parity.md`, has two placeholders: `[target tree]` and `[reviewer model]`. The first names the code tree from which Claude collects the port's `BUG(port)`, `TODO(port)` and `PERF(port)` markers, which record what the port deferred. The second names the model that the reviewers run on. You don't pick that reviewer model fresh at this stage. Its value comes from the Model plan that was signed off at the migration's feasibility gate, so copy it from there.